**Changing how much captured content Claude Desktop on 3P exports**

Any length between 256 and 15,000,000 characters can serve as the cutoff for content that Claude Desktop on third-party (3P) sends to your OpenTelemetry collector, so the 61,440-character default for the Claude and Code tabs can move down or up. One attribute is an exception: `tool_input`, exported with the `toolDetails` category, keeps its smaller limits whatever cutoff is chosen. Confirm that the collector and backend can accept longer values before raising it. The key that sets the cutoff is `otlpAttrMaxChars`:

```json
{
  "otlpAttrMaxChars": 10000
}
```